A finance director reviews a request from the security team, whose members say they lose hours working through threats by hand. He wants to know what benefit the proposed vendor promises. The vendor is Uptycs, and its claims appear in Anthropic's Powered by Claude directory of businesses that use Claude. Uptycs offers a Claude-powered AI security assistant, and its listing says that security teams "detect threats faster, investigate deeper, and respond confidently—transforming hours of manual analysis into minutes." The time claim addresses the team's complaint directly. The listing connects these results to natural conversation-driven investigations over a centralized security data lake. The director should record all of this as Uptycs's own claim.